**The `/btw` command in Claude Code**

`/btw` asks a side question about your current work in a Claude Code session, and the exchange is not added to the conversation history. Type the command followed by the question:

```
/btw what was the name of that config file again?
```

In the terminal, the answer appears in an overlay that you dismiss to return to the prompt. In the VS Code extension's chat panel, the command opens a side question panel rather than an overlay.